**Q: If I pick the `multiagent_20261001` type on a Claude Managed Agents agent, do I need to opt in to dynamic workflows separately?**

No opt-in is needed. With the `multiagent_20261001` type, dynamic workflows are on unless you disable them, so the extra step falls to people who don't want them. For context, `multiagent` is the agent configuration field in Claude Managed Agents (beta) that lets an agent hand work to other agents. It can do so by using them as subagents or through dynamic workflows. The same field optionally lets the agent consult an advisor model. An agent created without this field shows `"multiagent": null` in its create response.